An agency developer has to build an online shop and wants Claude Code to loop on it. His draft prompt is one line, "Create a complete e-commerce platform.", and it says nothing about checking the work.

The Ralph Loop plugin's README lists that line as a bad prompt. For incremental goals, it recommends phases, each with tests:

```markdown
Phase 1: User authentication (JWT, tests)
Phase 2: Product catalog (list/search, tests)
Phase 3: Shopping cart (add/remove, tests)

Output <promise>COMPLETE</promise> when all phases done.
```

For self-correction, it recommends a test-driven development (TDD) prompt in place of "Write code for feature X.":

```markdown
Implement feature X following TDD:
1. Write failing tests
2. Implement feature
3. Run tests
4. If any fail, debug and fix
5. Refactor if needed
6. Repeat until all green
7. Output: <promise>COMPLETE</promise>
```

Both prompts end with the completion promise, the phrase that signals the work is done.